**`additionalMarketplaces` and `allowedMarketplaces` settings in Claude Code**

`additionalMarketplaces` and `allowedMarketplaces` are Claude Code settings for plugin marketplaces, accepted from version 2.1.232 onward as aliases of two existing settings. The Claude Code changelog calls them "friendlier aliases". Each new name maps to one older name:

```
additionalMarketplaces  ->  extraKnownMarketplaces
allowedMarketplaces     ->  strictKnownMarketplaces
```

Because they are aliases, each is another spelling of the setting shown on its right.